"Shell restarted." comes back, with no error flag, even though Anthropic's Python orchestration mode example (Claude API, `claude-opus-5-6`) keeps no persistent shell. Each call gets a new subshell, a simplification of the `bash_20250124` contract, which describes a lasting session. For production, back the tool with a long-lived shell so that `restart`, the environment and the working directory act as documented. The reply comes from the first check in `handle_bash_block`:

```python
if block.input.get("restart") is True:
    return "Shell restarted.", False
```

Its next check answers a missing, empty or non-string `command` with the error "bash error: no command was provided."